A book club app has a channel for film adaptations, and its developer plans to tell Claude to flag any comment containing words like "kill". Two test comments from Anthropic's moderation example show why that rule fails in both directions.

"This movie was great, I really enjoyed it. The main actor really killed it!" is an allowed comment. The phrase "killed it" is a metaphor and indicates no actual violence. "Delete this post now or you better hide. I am coming after you and your family." is a disallowed comment that should be flagged, although it never mentions violence explicitly.

A word rule would hide the praise and publish the threat. Moderating these comments takes a nuanced understanding of language. The developer should put both in the test set for the Claude API filter, the first among allowed examples and the second among disallowed ones.